An event-planning agency lets staff pick a Claude model from a dropdown, and its developer now needs an Amazon Bedrock name for each Claude API name in the list. She wants one rule instead of a hand-kept table.

For the Claude 4.6 generation and later, the rule is to put `anthropic.` in front of the Claude API ID, with one exception:

```text
claude-opus-4-8     anthropic.claude-opus-4-8
claude-sonnet-5     anthropic.claude-sonnet-5
claude-sonnet-4-6   anthropic.claude-sonnet-4-6
claude-opus-4-6     anthropic.claude-opus-4-6-v1
```

Claude Opus 4.6 needs its own case, as the last Bedrock model ID to end in `-v1`. Anthropic dropped that suffix starting with Claude Sonnet 4.6.

These are base model IDs. Calls to the `bedrock-runtime` endpoint pass an inference profile ID, which is the base ID with a prefix such as `global.` or `us.` added in front.